`claude self-hosted-runner setup`, when run with no arguments on macOS and Linux, asks for the environment key in the terminal before Claude starts. It hides the key as the user pastes it. Claude Code 2.1.332 made this change to the self-hosted runner's setup command on November 25, 2026.

```
claude self-hosted-runner setup
```